A regional endpoint on Amazon Bedrock guarantees that data is routed through specific geographic regions, and it costs 10 percent more than a global endpoint. A global endpoint uses dynamic routing, which gives maximum availability. Bedrock offers this pair for Claude Sonnet 4.5, Claude Haiku 4.5, Claude Opus 4.5 and later models. The implementation details to follow depend on which interface your code calls, `bedrock-mantle` or `bedrock-runtime`.